**Briefing: Developer Features Shipped with Claude 3 Tool Use, May 30, 2024**

When Anthropic made tool use generally available for the Claude 3 models on May 30, 2024, it also built in features to help developers customize the end-user experience. Tool use is Claude's ability to interact with external tools and APIs. Four additions and one limitation were announced.

**Streaming.** Tool use with streaming reduces wait times. Anthropic said that it enables real-time responses in applications like customer support chatbots, making conversations smoother and more natural.

**Forced tool use.** This option lets developers instruct Claude on tool selection. They can specify which tools Claude should use, or they can leave the choice with Claude. According to Anthropic, this helps create more targeted and efficient applications.

**Images.** Tools also work with images, so Claude can incorporate image inputs in live applications.

**Visible reasoning in Opus.** Many developers had used Opus, a model in the Claude 3 family, to build sophisticated user-facing assistants during the tool use beta. Anthropic announced that Opus would now include thinking tags in its outputs, written as the word "thinking" in angle brackets. The purpose given was to clarify Claude's reasoning and to simplify debugging for developers.

**Limitation.** At the time of the release, the Claude 3 models were unable to support parallel tool calls. Anthropic stated this for the Claude 3 models as a group, whereas the thinking tags were described for Opus.